**Same error for someone else's channel and a nonexistent channel**

Send the Claude Tag API a request for a Slack channel in a workspace that your organization doesn't own, then one for a channel that never existed. Both come back as the same `404`, and workspaces behave likewise. What separates reachable records from these is ownership, which your organization has over a workspace and its channels while an organization owner's claude.ai connection to that workspace is active. The API is in beta and serves Claude Enterprise organizations only.